A 400 from Claude Haiku 5.5 with thinking set to `disabled`, or from Claude Sonnet 5.5 with `between_tools`, is expected when the request also sets `effort` in a system message's `output_config`. Both models require thinking on for this feature, known as per-message `effort` (beta `mid-conversation-output-config-2026-07-01`). The other eight models that offer it are Claude Opus 5, Opus 5.5, Opus 5.6, Sonnet 5.6, Fable 5.1, Fable 5.2, Mythos 5.1 and Mythos 5.2, subject to each platform's own limits.